**Q: We run a lot of production automation against Zoom, and now the team wants an AI assistant on top. How should we split the work between the REST API and MCP?**

The partner-built Zoom plugin for Claude, in Anthropic's `knowledge-work-plugins` repository, addresses this case in its "APIs vs MCP Routing" guide. For high-volume production automation combined with AI assistant workflows, the guide's decision matrix routes to both skills, `zoom-rest-api` and `zoom-mcp`.

Its note on the split reads: "Keep core actions in APIs; expose curated tool surfaces via MCP". In practice, your existing automation stays on the Zoom APIs, and the assistant works with a curated set of tools made available to it through Zoom MCP.